# Comparing Tool and Model Settings Across Claude Code Slash Commands

Two frontmatter fields shape how a Claude Code slash command runs: `allowed-tools` sets which tools it may use, and `model` sets which Claude model executes it. The plugin-dev plugin's frontmatter reference ties each setting to a purpose.

It gives three reasons to set `allowed-tools`:

| Reason | Aim | Example value |
|---|---|---|
| Security | Restrict the command to safe operations | `Read, Grep` (read-only) |
| Clarity | Document the required tools | `Bash(git:*), Read` |
| Bash execution | Enable bash command output | `Bash(git status:*), Bash(git diff:*)` |

The parenthesized part of a Bash entry is a command filter, and filters vary in breadth. `Bash(git status:*)` names one git subcommand, while `Bash(git:*)` covers git commands only, `Bash(npm:*)` npm commands only and `Bash(docker:*)` docker commands only. The widest value, `"*"`, allows all tools and is not recommended.

For `model`, the reference matches each value to a kind of work:

| Value | Recommended for | Example command |
|---|---|---|
| `haiku` | Simple, formulaic, low-complexity commands, frequent invocations, fast execution | Format code file |
| `sonnet` | Standard commands, balanced speed and quality | Review code changes |
| `opus` | Complex analysis, architectural decisions, deep code understanding, critical tasks | Analyze system architecture |

The two fields can appear together. A standard review command that reads files and runs git might use:

```yaml
---
description: Review code changes
allowed-tools: Bash(git:*), Read
model: sonnet
---
```